Renuka maintains an internal MCP server and wants to test its event features against Claude Code. She added the on switch to her repository's project settings, restarted, and saw no change. Moving it to local settings made no difference either.

The variable is `CLAUDE_CODE_EXPERIMENTAL_MCP_EVENTS`, and setting it to `1` turns on MCP events in Claude Code. Both of her attempts failed for the same reason: Claude Code ignores this variable in project and local settings. Exporting it in the shell before launch avoids those files:

```bash
export CLAUDE_CODE_EXPERIMENTAL_MCP_EVENTS=1
claude
```

The variable requires Claude Code v2.1.345 or later, so an older install needs updating first. To keep it across terminal sessions, she can add the `export` line to `~/.bashrc` or `~/.zshrc`.